**What cannot be tuned in a TRES Finance cost basis calculation**

When assets move between wallets in an internal transfer, TRES Finance carries their cost basis across automatically, and the API has no per-transaction setting for it. Caching, S3 queue persistence and the flow of the calculation are likewise out of reach. The tres-cost-basis skill in the TRES Finance plugin for Claude Code says its access is limited to starting a run and reading what comes out, because the work happens on the server in the engine it names as CostBasisCalculator and CostBasisManager.